**Q: First time organizing anything like this. We've got 40 people signed up for a table tennis cup at work. Is that too many for the bracket plugin on Claude, and is it meant for this kind of event?**

Forty players fits. The Tournament Bracket Maker plugin for Claude includes a component named `tournament-bracket-maker`, whose description gives a range of 2 to 64 teams or players in any sport. It is described as being for use when someone organizes a tournament, cup, playoff or game night and wants the bracket, the knockout or elimination draw, or the plan of who plays whom. A table tennis cup with 40 entrants matches both the kind of event and the stated size range.